The routing table in a library-catalog assistant maps each incoming alert to a team by workspace, and a notice about the company's own encryption key lands in the "unassigned" queue.

Nothing was dropped. Encryption key events from organization webhooks (beta, Claude API) name no workspace, because several workspaces can use one customer-managed key. Both `external_key.failed` and `external_key.recovered` have this form:

```json
{
  "type": "event",
  "id": "whe_8c1d5e2a9f4b7036d1e8a5c2f9b40d73",
  "created_at": "2026-11-20T09:14:07.482913Z",
  "data": {
    "type": "external_key.failed",
    "id": "ekey_011CZkZFr7KpXc4nMgSvQh3w",
    "organization_id": "org_011CZkZBj9RsYd3wNcHvKq6t"
  }
}
```

The router should key on `data.id`, which starts with `ekey_`, and match it to workspaces through their `external_key_id`. Two details affect `created_at`: the parser must accept fractional seconds, and the value marks Anthropic's first attempt to send the event, not the moment the key failed or recovered.